**Which tools does Windsor.ai for Paid Media list for actions, data, fields and connectors? I want the exact names.**

The plugin's page in the Claude marketplace gives its tools by name only, without descriptions. Two have action in their names: `list_actions` and `execute_action`. Alongside them are `get_data`, `get_fields` and `get_options`. Three refer to connectors: `get_connectors`, `get_connector_authorization_url` and `get_connector_connect_info`. Two refer to custom fields, `get_custom_fields` and `create_custom_field`, and there is also `upload_files`. These eleven are part of a list of nineteen tools; the other eight have names that refer to destinations, the current user, subscription and login URLs, and contacting Windsor.